The above-level extension quality test, part of English language arts rule R7 in Anthropic's `k12-lesson-differentiation` skill, asks one question: "what new thinking does this require that the at-level student isn't already doing?" An extension with no nameable new thinking is cosmetic and should not ship. The test rejects more of the same, a notation or vocabulary swap only, and restatement. If only one meaningful extension fits, only that one is included.